**Q: Moving my standalone Claude Code setup into a plugin. Where does each piece go?**

Everything goes under the plugin's own directory, which Claude Code calls the plugin root. Skills go in `skills/`, agents in `agents/`, hook configuration in `hooks/hooks.json`, and MCP server config in `.mcp.json`. For a plugin named `my-plugin`, the layout is:

```text
my-plugin/.claude-plugin/plugin.json
my-plugin/skills/
my-plugin/agents/
my-plugin/hooks/hooks.json
my-plugin/.mcp.json
```

The first line is the manifest, the file that names the plugin, and it is the only thing that belongs in `.claude-plugin/`. Expect the names to change after the move as well: plugin skills and agents gain the plugin name as a prefix, as in `/my-plugin:hello`.